**Which Zoom OAuth flows call for CSRF protection**

Two flows are named in the first of five OAuth best practices that the partner-built Zoom plugin gives for preventing Cross-Site Request Forgery (CSRF): User OAuth and Device Flow. For both, the instruction is unconditional and reads "Always use state". The word refers to the `state` parameter, the OAuth value that an app generates at random and later checks for a match. The list appears in the plugin's state-parameter guide in Anthropic's knowledge-work-plugins repository.